"Claude for Nonprofits: Moving Your Workflow Beyond Chat" is an Anthropic webinar that can be watched on demand. It was presented as a live, hands-on session about the steps that come after using Claude in chat, namely Projects, Skills and Connectors. Each of these was shown on real nonprofit workflows so that viewers could see exactly what changes at each step. The featured speaker was Melissa Heinz of Beneficial Deployments at Anthropic.